**After turning on the host allowlist on GKE, my agent's downloads stopped working. What did I overlook?**

Check whether the download hosts are listed. In the `cma-sandboxes` Helm chart for Claude Managed Agents (beta), setting `egress.mode` to `fqdnGke` limits connections to port 443 on the hosts in `egress.fqdnGke.hosts`. Add every host that your agents' commands need, and keep `api.anthropic.com` unless sandboxes call the API through a proxy:

```yaml
egress:
  mode: fqdnGke
  fqdnGke:
    hosts:
      - api.anthropic.com
      # plus each host your agents' commands need
```

List only hosts whose DNS you trust, since any address that a listed name resolves to is allowed. This mode requires GKE with Dataplane V2. On other clusters, including GKE without Dataplane V2, the default egress mode is the only one.